# Decision Guide: Delivery, Framework and Resolution for a Zoom Video SDK Web App

Several early choices change how an app uses the Zoom Video SDK for Web, the JavaScript library for custom browser video sessions. The answers below follow the Zoom plugin's `video-sdk/web` skill in Anthropic's knowledge-work-plugins repository.

**Will the SDK load from the CDN?**
If so, the export name is `WebVideoSDK.default`, not `ZoomVideo`. Reachability is a second concern: some networks or ad blockers may block `source.zoom.us`. Either allowlist that host or use a permitted fallback strategy.

**Is the app written in React?**
An official library exists for this case, `@zoom/videosdk-react`. It supplies four hooks, `useSession`, `useSessionUsers`, `useVideoState` and `useAudioState`, along with two pre-built components, `VideoPlayerComponent` and `ScreenSharePlayerComponent`. The skill covers it in `examples/react-hooks.md`.

**Is the app built on Next.js or Vue/Nuxt?**
Then the relevant guide is `examples/framework-integrations.md`. It deals with server-side rendering (SSR) considerations, with patterns for generating the JWT on the server, and with using the SDK on the client side only. The JWT is the server-generated signature listed among the SDK's prerequisites.

**Does the app need 720p or 1080p video?**
HD carries a server requirement. Those resolutions depend on SharedArrayBuffer, for which the server must have COOP/COEP headers. The app can check whether HD is supported by calling a method on the session's stream object:

```js
stream.isSupportHDVideo()
```